**`telemetry.forward_to` in Claude apps gateway**

`telemetry.forward_to` lists the destinations to which Claude apps gateway relays OpenTelemetry (OTLP) traffic from Claude Code. Set together with `listen.public_url`, it makes the gateway work as an authenticated OTLP relay: the gateway pushes the OTEL exporter settings to connected clients and forwards what they send, verbatim, to every destination on the list. Each destination gets metrics only by default. Logs and traces reach a destination only with further `telemetry` configuration.